A data scientist on a pharma target discovery team already knows Harmony well and asks whether he can keep using it when merging data from different technologies, or whether a single model has to do all the work.

The sysVI reference in the scvi-tools skill of Anthropic's bio-research plugin offers Harmony plus scVI as an alternative to sysVI (System Variational Inference), saying that combining methods can work well for cross-system integration. PCA runs first, and Harmony then provides an initial alignment on the `system` column, which labels each dataset's technology:

```python
import scanpy.external as sce

sc.pp.pca(adata)

sce.pp.harmony_integrate(adata, key="system")
```

The Harmony function comes from `scanpy.external`, imported as `sce`. From there he has two options according to the reference: train scVI on the Harmony-corrected embedding, or use the Harmony representation directly.